# Code review: one image, two Messages API calls

A developer submitted this Python change, which uses the Anthropic SDK to describe a picture with `claude-opus-5-6`:

```python
import base64
import anthropic
import httpx2

image_url = "https://platform.claude.com/docs/images/vision-example.jpg"
image_data = base64.standard_b64encode(httpx2.get(image_url).content).decode("utf-8")

base64_block = {
    "type": "image",
    "source": {"type": "base64", "media_type": "image/jpeg", "data": image_data},
}
url_block = {"type": "image", "source": {"type": "url", "url": image_url}}

for image_block in (base64_block, url_block):
    print(anthropic.Anthropic().messages.create(
        model="claude-opus-5-6",
        max_tokens=1024,
        messages=[{"role": "user", "content": [
            image_block,
            {"type": "text", "text": "What is in the above image?"},
        ]}],
    ))
```

**What is correct.** Both blocks are well formed. The `base64` source supplies `media_type` together with the encoded string in `data`, and the `url` source supplies the address. Each request joins an image and a question in a single user message, with the image ahead of the text, as in Anthropic's own example.

**What needs to change.** The loop asks the same question about the same picture twice. The `base64` and `url` source types are two routes for delivering one image, so application code needs only one of these requests. Anthropic's example shows both side by side as options and tells developers to send just one.

**Suggested revision.** This image already has a web address, so keeping `url_block` gives the shorter program. That block has no `media_type` or `data` field, so the `httpx2` download, the encoding line and both related imports can be deleted. Keeping `base64_block` and removing `url_block` would also fix the duplication.